clinical-note-extract is a skill in Claude for Healthcare, Anthropic's experimental plugin in the GitHub repository anthropics/healthcare. It performs structured extraction from clinical notes with span-level provenance and null-safety: extracted values are tied to the verbatim text they came from, and missing values come back as explicit nulls. The plugin's warning covers the skill as well. It is not validated for clinical use, is not a medical device, and should not drive patient-care or coverage decisions without qualified human review.